**Q: Where's the delete option for a Claude Console org? Can't find it.**

It's on the Organization page in Claude Console settings. Log in to your Console Admin account, go to platform.claude.com/settings/organization, and click the red "Delete organization" button. Make sure the account you log in with is an Admin account, because only Console Admins can request deletion. Clicking the red button begins the process but doesn't finish it, as an acknowledgment and a typed confirmation still follow. Before you start, confirm you have the right organization, notify its users (all of them are affected) and back up any needed data, because the deletion can't be reversed after seven days.